Switching a GoHighLevel workflow on, or taking a live one off, comes after two safeguards in the Workflow Builder for GoHighLevel plugin: a final check, and a yes from the user given separately. A request to activate, launch or go live with a workflow is the kind this Claude marketplace plugin routes to the skill built for that step, publish-automation.